# Worked example: reading the `slash-command-test` command in claude-cookbooks

Anthropic's claude-cookbooks repository on GitHub has a `claude_agent_sdk` folder of recipes for building agents with the Claude Agent SDK. One example there, `chief_of_staff_agent`, defines a custom slash command in a Markdown file, `.claude/commands/slash-command-test.md`. The whole file is short enough to read at once:

```markdown
---
name: slash-command-test
description: example of how a slash-command works
---

Reverse the following sentence word wise: $ARGUMENTS
```

**The frontmatter.** The lines between the two `---` markers are YAML frontmatter, a block of key-value settings at the top of a Markdown file. This block has two keys. The `name` key holds `slash-command-test`, which matches the file name without its `.md` extension. The `description` key holds `example of how a slash-command works`, so the file labels itself as a demonstration.

**The body.** Below the frontmatter is a single line of prompt text. It ends in `$ARGUMENTS`, a placeholder whose position is taken by a sentence, and it tells Claude to reverse the word order of that sentence.

**Filling in the placeholder.** Suppose the sentence is "the team meets on Monday". With that text standing where `$ARGUMENTS` stood, the prompt reads:

```text
Reverse the following sentence word wise: the team meets on Monday
```

The phrase "word wise" sets the unit of reversal. The request is to put the words in the opposite order while each word keeps its spelling, which for this sentence gives "Monday on meets team the". A letter-by-letter reversal would be a different task from the one this prompt describes.